**Which bytes a transparency log signature covers**

Signature checks depend on exact byte boundaries, and the checkpoint of the Access Transparency transparency log (beta, served by Anthropic's Compliance API to eligible customers) has two such boundaries. A checkpoint is the signed statement that commits to every entry in an organization's log. It arrives as `text/plain` in the C2SP signed-note format.

**The first boundary is the blank line.** Above it is the note body: the origin (the log's name), the tree size in decimal, and the root hash in base64, each on its own line. Below it is one signature line per key that signed. The signed message is every byte before the blank line, and that includes the newline that ends the body. More lines may follow the root hash. A verifier ignores the meaning of lines it does not understand, yet those lines are covered by the signature and stay in the message being checked.

**The second boundary is four bytes into a signature value.** A signature line opens with an em dash (U+2014), names the origin, and closes with a base64 value. Once decoded, the first 4 bytes are the `key_hash`, which picks the entry of the verifier key set to use. The signature is everything after them. Lines that name a different origin, or whose key hash the verifier does not hold, are ignored.

The selected key's `algorithm` then determines how message and signature are checked:

- With `ecdsa_p256_sha256`, the signature is ECDSA P-256, encoded as ASN.1 DER, over the SHA-256 of the note body.
- With `ml_dsa_65`, the signature is ML-DSA-65, as defined in FIPS 204, over the note body with an empty context string.